Finding Claude Code in the classic renderer right after a crash is expected from v2.1.236 on, unless `CLAUDE_CODE_NO_FLICKER=1` is set. The CLI falls back that way when the previous fullscreen session on the same machine died too early. A session avoids that outcome by drawing a first frame and afterward running 10 seconds, or by drawing it and being closed through Ctrl+C, Ctrl+D, or `/exit`. Crashing before meeting that test makes it a failed start of fullscreen rendering, which is a research preview.